**`autoModeClassifierModel`**

`autoModeClassifierModel` is a configuration key in Claude Desktop on 3P that keeps Claude Code's built-in Auto mode safety check on one model, for both tasks and Code sessions. That check reviews Claude's actions when the model provider doesn't. Choose a model that your provider serves, such as Claude Sonnet 5.

```json
{
  "autoModeClassifierModel": "claude-sonnet-5"
}
```

Replace the ID with your provider's. The key has no influence on reviews that the provider performs itself. A weaker model may allow actions that the default would block.